**Keeping a mod's value after restarting Claude Code**

For a counter to pick up where it left off in the next session, a Claude Code mod (a plugin with hook code) saves it under a key with `await $.store.set('count', count)` whenever it changes. The mod then loads it at startup, as this JavaScript hook does:

```javascript
on('session.start', async ($, e, next) => {
  const saved = await $.store.get('count')
  if (typeof saved === 'number') count = saved
  return next(e)
})
```

Both calls use `$.store`, the key-value store that lasts across sessions on your machine.